**How often does a self-hosted Managed Agents worker refresh memory stores, and can I drop it to one second?**

The default is 15 s and the floor is 5 s, so one second is out of range. The setting is the memory sync interval on `EnvironmentWorker`, the SDK worker running in your sandbox, and its unit differs by language:

| SDK | Option | Unit |
|---|---|---|
| Python | `memory_sync_interval` | seconds |
| TypeScript | `memorySyncIntervalMs` | milliseconds |
| Go | `MemorySyncInterval` | duration |

Ten seconds is therefore `10` in Python, `10_000` in TypeScript and `10 * time.Second` in Go. Lowering the value shortens the period in which the local copy of a memory can be stale. The price is a larger number of requests to the memory store.